Sales, risk, accounting, finance and recruiting staff at Ramp, a financial operations platform, were able to draw insights straight from company data even though they were non-technical. Specialized coding knowledge was not required, because they could work with the data in natural language. Anthropic's customer story credits this to the interface that Claude Code provided.